**Q: The model came back from my MCP server's sampling request wanting to call tools. How does it know which result goes with which call, and can I skip one?**

You can't skip any. In MCP version `2026-07-28`, when replying to a sampling result with `stopReason: "toolUse"`, a server MUST answer each `ToolUseContent` item (a tool call) with a `ToolResultContent` item (its result) that has a matching `toolUseId`.

Given this call:

```json
{ "type": "tool_use", "id": "call_abc123", "name": "get_weather", "input": { "city": "Paris" } }
```

the result repeats the ID:

```json
{
  "type": "tool_result",
  "toolUseId": "call_abc123",
  "content": [{ "type": "text", "text": "Weather in Paris: 18°C, partly cloudy" }]
}
```

Tool-enabled requests may only go to clients that declared `sampling.tools`. Sampling is deprecated as of `2026-07-28`.